A team switches its tool-using agent to Claude Opus 4.6 and keeps both the fixed `budget_tokens` budget and the `interleaved-thinking-2025-05-14` beta. Thinking now shows up only at the start of each turn. Resending the beta won't help, since Claude Opus 4.6 pays it no attention. On that model, the Claude API feature to use for thinking between tool calls is adaptive thinking.